A report that counts only Cowork sessions running on users' machines in Claude Desktop overlooks the ones in Anthropic-managed cloud environments. Those include cloud runs of Cowork scheduled tasks and sessions begun on claude.ai web or mobile. In the Compliance API for Claude Enterprise organizations, the local session endpoints give the on-machine sessions the `product_surface` (product identifier) `cowork`, while the remote session endpoints give the cloud ones `cowork_remote`.